Consider a company with two Claude organizations, one of which runs a Claude Managed Agents (beta) session in a cloud sandbox with `limited` networking. A key from any workspace of the organization running the session belongs to what the Claude API restrictions call "the session's organization". A key from the company's second organization falls under "another organization", despite the shared corporate owner. The exception is an API key or access token from a trusted organization, unless the call triggers a Claude Code routine.